**Keeping subagents on the main conversation's model**

To have Claude Code subagents use whatever model the main conversation runs on, turn on forcing without naming a model: set `CLAUDE_CODE_SUBAGENT_MODEL_FORCE` to `1` and leave `CLAUDE_CODE_SUBAGENT_MODEL` unset. Forcing needs Claude Code v2.1.257 or later. Explore, the built-in subagent for searching codebases, keeps its built-in model rule in this setup. As an example, under a Fable parent conversation Explore runs on Opus with a Claude subscription, while on Amazon Bedrock it remains on Fable.